**Reviewing a dependency update that moves the `anthropic` crate up one minor version. How carefully should I look?**

Look at it as an update that may break your code. The Anthropic Rust SDK numbers its releases according to SemVer as Cargo defines it (https://doc.rust-lang.org/cargo/reference/semver.html), and the SDK is in beta: minor releases before version 1.0 can include breaking changes. A breaking change is possible in such a release, though not guaranteed, so build the project and run its tests before merging. The warning applies to releases before 1.0. The crate's version number is also a different thing from the Claude API version that the SDK sends with requests, which is `2026-10-21` in the documented release.